Skipping a setup step is unsafe when an authorization server leaves `typ`, `agent_id`, and `resource` unchecked in the workload authorization grants that a self-hosted Claude Managed Agents deployment signs. That is the situation with Keycloak, the open-source identity and access management server. It can accept the grants, and its setup steps exist to cover those three missing checks. None of them is optional, and any default setting that they don't change should stay at its original value.